**A Monday chore that keeps getting forgotten**

Noor's calendar reminds her each Monday to rescore competitor screens, and most weeks meetings swallow the slot. Her team keeps dropping new screenshots into the folder regardless.

A scheduled task in Claude Cowork can run the job for her. Noor either opens Scheduled in the sidebar or asks Claude to set one up, using `/heuristic-audit`, the custom skill she saved earlier with her scoring rules:

```
Set up a scheduled task for Mondays at 10am: check Competitive/Teardown-Q2 for new screenshots and re-run /heuristic-audit, updating the scorecard and flagging any heuristic where a competitor overtook us.
```

One condition matters. Because the folder is on her computer, Noor must keep the computer on and awake with the Claude desktop app open, so that Claude can access the folder during the scheduled task.